The supplier-quote-request skill of Claude for Manufacturing records a sourcing decision only when the buyer states it, after the bid comparison was on screen, naming a supplier that appears on it. Its example is "Go with Example Finishing at both breaks." Generic continuation does not qualify. "Go ahead", "do what you think", and "pick the cheapest" (the last when said before any comparison was shown) get the comparison and the next-step question instead.